# Briefing: Automation and Its Limits in Regulatory-Legal Gap Tracking

**Subject.** The regulatory-legal plugin in Anthropic's claude-for-legal repository tracks compliance gaps, the shortfalls found when a regulation is compared with company policy. Two components share the follow-up work: the gap-surfacer skill, which maintains the tracker, and the reg-change-monitor agent, which produces a digest.

**What the agent reports.** The digest carries the number of gaps and the age of the oldest one still open. Any gap that has gone overdue is moved to the top of the digest.

**What the agent runs.** It performs the due-date reminder check and sends outstanding Slack notifications. Those messages remain subject to the gap-surfacer rule of per-send confirmation, under which the user sees a preview of the message and its recipients and must give an explicit yes. The rule has no exception for scheduled or batched sends.

**What the skill does not do.** The gap-surfacer skill lists three limits on itself.

1. It does not close gaps on its own. A closure depends on a resolution note and on the human action described in that note.
2. It does not send Slack notifications when the Slack MCP, the connection to Slack, is not configured. The fallback is a flag in the status report.
3. It does not send more than one reminder per gap in any 7-day period. The skill's own phrasing is "Nag once, not constantly."

**Consequence for teams.** A team that has not configured the Slack MCP needs to read the status report to learn which owner notifications were not sent and require manual follow-up.